When a shopper closes the tab, a grocery price-comparison service should stop waiting for Claude's product summary. That service is in Go. Its companion crawler, written in Rust, needs asynchronous calls and failures that the code can distinguish by type.

For the Go side, Anthropic's Go SDK offers context-based cancellation, which fits the abandoned-request case, and it is configured with functional options. The package path includes the `/v2` suffix, and the latest version is `2.27.0`:

```
github.com/anthropics/anthropic-sdk-go/v2
```

For the crawler, Anthropic's Rust SDK is the `anthropic` crate on crates.io, latest version `0.5.0`. It is an async client with typed requests and typed errors. The team should note that the Rust SDK is in beta, whereas the Go SDK has no beta label. Both are general-purpose clients for the Claude Messages API.